# Troubleshooting: argument mistakes in `client.Beta.Organization` calls

Methods under the beta organization namespace of the Anthropic Go SDK (anthropic-sdk-go) do not share one argument pattern. Some want only an ID, and others want an ID plus a params struct, the typed value passed as the last argument.

**Symptom: too many arguments to `APIKeys.Get`.** The signature is `client.Beta.Organization.APIKeys.Get(ctx, apiKeyID)`, which performs GET /v1/organizations/api_keys/{api_key_id}. The third argument belongs to `Update`, which takes `anthropic.BetaOrganizationAPIKeyUpdateParams` and performs POST on that path. Either way the result is `(*anthropic.BetaAPIKey, error)`.

**Symptom: searching for a params type for `ExternalKeys.Validate`.** None is needed. Call `client.Beta.Organization.ExternalKeys.Validate(ctx, externalKeyID)`. It validates the external key with POST /v1/organizations/external_keys/{external_key_id}/validate and gives back `*anthropic.BetaOrganizationExternalKeyValidateResponse`.

**Symptom: too few arguments to `Federation.Issuers.Get`.** Federation issuers follow the other pattern. After `federationIssuerID`, `Get` expects `BetaOrganizationFederationIssuerGetParams`, `Update` expects `BetaOrganizationFederationIssuerUpdateParams` and `Archive` expects `BetaOrganizationFederationIssuerArchiveParams`. The first two use GET and POST on /v1/organizations/federation_issuers/{federation_issuer_id}, the last posts to /v1/organizations/federation_issuers/{federation_issuer_id}/archive, and each yields `*anthropic.BetaFederationIssuer`.

```go
var q anthropic.BetaOrganizationFederationIssuerGetParams
issuer, err := client.Beta.Organization.Federation.Issuers.Get(ctx, federationIssuerID, q)
```

**Symptom: a workspace removal compiles but passes the rule's ID.** Check the second argument of `client.Beta.Organization.Federation.Rules.Workspaces.Remove`. It must be the workspace ID, even though the sibling methods `List` and `Add` take the federation rule ID in that position. The call also needs `anthropic.BetaOrganizationFederationRuleWorkspaceRemoveParams`, sends DELETE /v1/organizations/federation_rules/{federation_rule_id}/workspaces/{workspace_id}, and returns `*anthropic.BetaOrganizationFederationRuleWorkspaceRemoveResponse`.